**A revoked CA on a Claude Enterprise MCP tunnel**

A revoked certificate authority (CA) stops working for the tunnel the moment it is revoked. Any install that still depends on it sees its requests fail at once, and the failures continue until an Owner (Owner or Primary Owner in claude.ai) adds that CA again or the CA is replaced. The rule that follows is to revoke only after establishing that no install of the tunnel uses the CA. For a research preview tunnel, this guidance covers release 3.0.0 and later.